**`MCP_SDK_GENERATION=v1` and the issuer check in Claude Code**

`MCP_SDK_GENERATION=v1` turns off the issuer check that Claude Code runs during MCP OAuth sign-ins, the comparison of a redirect's `iss` parameter with the issuer in the server's metadata. Start Claude Code with it and sign in again to connect while a server that triggers `Issuer mismatch in authorization response` is being fixed.

```text
MCP_SDK_GENERATION=v1
```

The setting removes a protection against mix-up attacks for every server, and token requests can go over plain HTTP. The server-side fix is the better choice.